**Message threads and two organization-wide settings**

Message threads let the Claude Messages API store a conversation for a short time, which spares later requests from resending it. The feature is in beta, uses the `thread` request field, and needs the `message-threads-2026-08-12` header on every request. Support stops at the organization level in two cases: an organization with HIPAA readiness enabled, and an organization with Inference hooks enabled. Either setting alone is enough to rule threads out. Such an organization sends its Messages requests without `thread`, each carrying the full conversation.